Nadia's Claude Code mod starts her dev server as a background shell command. Right after she stopped a turn with Esc, the server failed to come up and the mod threw nothing.

In the Claude Code mods API, `$.tool.call` is refused after an interruption when it targets Bash with `run_in_background: true`, Monitor, or CronCreate. The refused call resolves with this shape, where `<tool>` is the tool's name:

```javascript
{ deny: '<tool> was not run: it starts background work, a schedule or a goal, and <reason>' }
```

When the user has stopped a turn, `<reason>` is `the session was stopped and nobody has sent input since`, and refusals last until her next input. Nadia's mod should read `deny`, save the arguments when it contains that string, and repeat the call from a `turn.complete` hook, since nothing repeats it automatically. This handling needs Claude Code v2.1.304 or later.